An apply on a Claude Tag Slack channel that fails and leaves everything unchanged may have tried to clear a setting that the API would not clear. Two settings can cause this. Clearing `environment_id` is refused when it names a restricted runner pool, and clearing `guest_policy` can be refused. The fix is to copy the value that the channel stores into `settings`. This behavior is documented for the Anthropic Terraform provider's `anthropic_beta_claude_tag_slack_channel` resource.